A dashboard at a web agency shows a small surprise. After the team began running its ticket-fixing agent cheaply first and escalating only the tickets whose tests failed, the pass rate rose slightly. Someone concludes that starting cheap makes results better.

The team is re-running failures at higher effort, where effort is the Claude API parameter that governs thinking, tool calling, and self-verification. The policy should be adopted for its cost saving, not for the accuracy lift. Most of that small lift is simply the second attempt.

Anthropic's Claude Opus 5.5 results on a SWE-bench Pro subset show this. Running at `low` with failures re-run at `high` solved about 97% of tasks, against 95.3% for everything at `high`. Re-running the failures of one `high` run at `high` scored about the same, for more money. The agency's real gain is the lower cost per task.